**I have speech audio in a `BytesIO` buffer. How do I get text out of it to send to Claude, and roughly how slow is that step?**

The Claude Cookbook's Python notebook "Low latency voice assistant with ElevenLabs" does this with ElevenLabs speech-to-text and the `scribe_v1` model. It first rewinds the buffer to the start with `seek(0)`, then passes it as `file` and reads the result from `transcription.text`:

```python
audio_data.seek(0)
transcription = elevenlabs_client.speech_to_text.convert(file=audio_data, model_id="scribe_v1")
print(transcription.text)
```

Here `audio_data` is the `io.BytesIO()` buffer and `elevenlabs_client` is an `elevenlabs.ElevenLabs` client. As for speed, the notebook's sample run transcribed the short phrase "Hello, Claude." in 0.54 seconds. That figure is a single measurement on one brief clip. The string in `transcription.text` becomes the user message sent to Claude.